The data-explorer template, part of the Playground plugin for Claude Code, recommends two row-based controls for playgrounds (single-file interactive HTML explorers) about data queries. For adding filter or condition rows, it suggests an Add button that creates a row of dropdowns plus an input, with "WHERE column op value" as the example. For join type or aggregation, it suggests a dropdown per row, offering choices such as INNER/LEFT/RIGHT or COUNT/SUM/AVG.